**Our developers are sensible people. Isn't it enough to tell them to sandbox their MCP servers however they like?**

That leaves isolation to each user's initiative, which is what an organization should avoid. Decide on a default runtime posture, meaning the standard way local Model Context Protocol (MCP) servers run on managed machines, and write it down. An example of such a rule is "third-party servers run in containers with no home-directory mounts." The default matters because a local MCP server run as a bare process inherits environment variables and can read anything the user's account can read, including SSH keys and cloud credentials. A container is not an impenetrable boundary, but it removes that default access to the environment, files and keychain.